**Where the format and the encoded bytes go in an inline Claude image**

Sending a PNG inline to the Claude Messages API means stating two things about it: its format and its encoded contents. These are the keys `media_type` and `data`, and both are nested within `source` rather than placed beside the block's outer `"type": "image"`. A `source` built this way is labeled `"type": "base64"`, and the whole structure is the base64 image block. A Python version, assuming `image_data` is the already encoded string:

```python
source = {"type": "base64", "media_type": "image/png", "data": image_data}
block = {"type": "image", "source": source}
```